**Q: How do I give my Python `EnvironmentWorker` a chance to save memory changes when its container gets stopped?**

Turn the stop signal into a task cancellation. In a self-hosted sandbox for Claude Managed Agents (beta), canceling the `handle_item()` task lets the worker upload memory files that changed and remove the memory store directories before exiting. Start it with `asyncio.create_task`, attach `task.cancel` to `SIGINT` and `SIGTERM`, and suppress the resulting `CancelledError`:

```python
import asyncio
import contextlib
import signal
from anthropic import AsyncAnthropic
from anthropic.lib.environments import EnvironmentWorker

async def main() -> None:
    async with AsyncAnthropic() as client:
        worker = EnvironmentWorker(client, workdir="/workspace")
        task = asyncio.create_task(worker.handle_item())
        loop = asyncio.get_running_loop()
        for signum in (signal.SIGINT, signal.SIGTERM):
            loop.add_signal_handler(signum, task.cancel)
        with contextlib.suppress(asyncio.CancelledError):
            await task

asyncio.run(main())
```

Use this program as the sandbox's entrypoint.